The applicable endpoints in the data handling terms for Claude Managed Agents memory (memory stores, in beta) number three:

- `/v1/agents`
- `/v1/sessions`
- `/v1/environments`

Each has the same two statuses. For HIPAA, the status is not eligible, and it applies to all Managed Agents sub-features. For zero data retention (ZDR), the status is also not eligible, with self-hosted Managed Agents under Legacy ZDR as the exception.